The clinical-trial-protocol-skill in anthropics/life-sciences uses lazy loading for its subskill files, the markdown instruction files behind each workflow step. It tells Claude to read a step's file only when that step is about to execute, and never in advance or "to prepare". For example, `references/01-research-protocols.md` is read when Step 1 needs to run. The skill also tells Claude to run steps sequentially rather than in parallel, with protocol development Steps 2, 3 and 4 executed in order.